**Reference sheet: the tools in the tldraw listing**

The Claude marketplace page for tldraw, whose tagline is "Let Claude sketch, draw, and diagram with you," includes a section headed "Tools." Six tool names appear there, in this order:

1. `diagram_drawing_read_me`
2. `create_shapes`
3. `update_shapes`
4. `delete_shapes`
5. `read_checkpoint`
6. `save_checkpoint`

All six names are lowercase and join their words with underscores. Sorted by spelling, they fall into three groups. Three end in `_shapes` and begin with create, update or delete. Two end in `_checkpoint` and begin with read or save. The remaining one, `diagram_drawing_read_me`, stands alone and is listed first. The listing gives these names only, with no description or parameters next to them.

The descriptive text on the same page says what the product is for. It invites users to draw and diagram while they work with tldraw and Claude. It also states that a request for a mind map, wireframe, architecture diagram or flowchart results in that drawing appearing.

Anyone looking for the entry can find it at claude.com/marketplace/plugins/tldraw, where an "Add to Claude" link sits beneath the tagline.